At a regional school district, Aisha manages the staff's Zoom account. She wants a script that prints every job category already set up in the account and, if one for help-desk staff is missing, adds it.

The Zoom Accounts API handles this under its Roles tag. According to the Accounts reference in the Zoom plugin for Claude, part of Anthropic's `knowledge-work-plugins` repository, both calls share the `/roles` path:

```
GET  https://api.zoom.us/v2/roles
POST https://api.zoom.us/v2/roles
```

`GET /roles` lists roles, and its operation ID is simply `roles`. `POST /roles` creates a role, and its operation ID is `createRole`. An operation ID is the name Zoom's API Hub OpenAPI document assigns to an endpoint. Aisha's script calls the `GET` first and the `POST` only when needed. She confirms the exact scopes on each operation's API Hub page before implementing it.